Giving one Slack workspace or channel wider network reach in Claude Tag takes two steps. First, create an organization-shared environment, meaning a sandboxed compute configuration for sessions, at a more permissive network access level. Second, open that workspace's or channel's page and set the new environment there. This doesn't help in places where Claude has channel-only access, such as Slack Connect channels, since a scope's environment doesn't apply to them. The setting on the page is found under **Advanced > Sessions > Environment**.